**MCP tunnels on Claude Platform: what they are and what a local setup contains**

An MCP server exposes tools that Claude can call. When that server lives on a private network, MCP tunnels on Claude Platform give Claude a path to it while nothing listens on a public port. The feature is in research preview, and access has to be requested at https://claude.com/form/mcp-tunnels before it can be tried.

The quickest way to test a tunnel locally is a Docker Compose deployment with manual credential provisioning, in which the developer copies the tunnel's credentials from the Claude Console and generates certificates by hand. That setup is meant for local testing. A production rollout follows the separate guides titled "Deploy with Helm" and "Deploy with Docker Compose".

In the local quickstart, the tunnel stack is two containers: the proxy, whose Compose service is named `mcp-proxy`, and `cloudflared`. A sample MCP server runs next to them as a third service. Once all of them are up, Claude reaches the sample server at this address:

```
https://echo.<your-tunnel-domain>/mcp
```

The `echo` label in that hostname comes from the proxy's configuration file, `config/mcp-proxy.yaml`. Its `routes` block pairs a subdomain of the tunnel domain with an internal address:

```yaml
listen_addr: ":8080"
tunnel_domain: ${TUNNEL_DOMAIN}
tls:
  cert_file: /data/tls.crt
  key_file: /data/tls.key
routes:
  echo: http://hello-mcp:9000
```

`${TUNNEL_DOMAIN}` is filled in by the shell when the file is written. The proxy listens on port 8080, reads its certificate and key from `/data`, and maps `echo` to the internal server at `http://hello-mcp:9000`.